Carrying project context, past decisions and patterns from one conversation to the next is the benefit the claude-automation-recommender skill claims for one server in its File & Data group. The skill, part of the claude-code-setup plugin, suggests that server for projects that run a long time, for user preferences that should be stored, and for building up knowledge from learned patterns. This MCP (Model Context Protocol) server, meant for memory that persists between sessions, is Memory MCP.